**Help-desk log: three Claude Sheets tickets at an Enterprise organization**

Claude Sheets is the spreadsheet built into Claude, offered in beta on Pro, Max, Ultra, Team, and Enterprise plans.

**Ticket 1: "I can't use Sheets, but another department can."** On Team and Enterprise plans, Owners and Primary Owners control Claude Sheets in Organization settings > Artifacts, under Templates, and Artifacts itself must be on. An admin can also turn off Sheets in Organization settings > Capabilities. Those settings were on here, so the next check was custom roles, which on Enterprise plans can limit Claude Sheets to specific groups once it is on.

**Ticket 2: "The Undo option vanished."** After Claude finishes a change, a card states what it updated, and "Undo," when the card shows it, takes back that one change. The card lasts only a few seconds once you're back in the sheet and leaves as soon as you work in the cells. This user had kept typing. The remaining option was Version history, with the warning that restoring an earlier version also removes the edits made after it.

**Ticket 3: "The date picker won't open, and I need two owners per task."** Double-clicking a date opens the picker unless a formula calculates the date, which was the case in this cell. A new date cell comes from right-clicking, selecting "Insert," then "Date"; "Dropdown" and "Checkbox" sit in the same menu. For owners, Team and Enterprise users type @ in a cell and select someone from their organization. A cell holds several people, and clicking it adds more.